**What does `ui.domain` control in an MCP App, and where does it go?**

`Resource._meta.ui.domain` is the sandbox origin that your MCP App is served from. An MCP App is the interactive UI that an MCP server renders inside a Claude conversation. Put the field on the content item that your server's `resources/read` handler returns, together with the rest of that resource's `_meta.ui`. Each host defines its own format for the value. For Claude, it is the first 32 hex characters of the SHA-256 of your server URL, followed by `.claudemcpcontent.com`. If Claude shows an error instead of your app after you set it, see the Troubleshoot MCP Apps page in the Claude docs.